Not everything on Claude Platform is part of the standard API yet. New model capabilities and experimental features can be used ahead of that point through a specific mechanism. Claude Managed Agents, currently in beta, is reached this way with the value `managed-agents-2026-04-01`. The mechanism is the beta header, and that value is the one its permission policies require.